Getting a user's message to the agent and getting the live reply back use separate paths in the road trip planner quickstart for Claude Managed Agents. Outbound, the server invokes `sessions.events.send(user.message)` when the browser calls `POST /api/chat`. Inbound, a single EventSource in the browser receives the session's event stream, requested upstream as `GET /v1/sessions/{id}/events/stream?event_deltas[]=agent.message&event_deltas[]=agent.thinking`. That inbound path runs through a thin server-sent events proxy at `GET /api/stream`, whose code lives in `src/app/api/stream/route.ts`.